`ANTHROPIC_WORK_SECRET` carries the per-session `secret` into a Claude Managed Agents (beta) self-hosted sandbox, and forwarding it there fixes a worker that logs `the work item carried no sessions token`. The SDK worker's single-item method (`.handle_item()` in Python, `.handleItem()` in TypeScript, `.HandleItem()` in Go) falls back to this environment variable for the secret. One case calls for a different step: if an in-process worker, which polls and runs in one process, still logs the line, contact support.